One trailing slash is enough to turn a Workload Identity Federation (WIF) token exchange on Claude Platform into a `401 authentication_error`. Anthropic compares the issuer named inside the JWT with the registered value byte for byte, scheme included. To see what the identity provider actually put in the token, extract `iss` with `jq`:

```bash
jq -rR 'split(".")[1] | gsub("-";"+") | gsub("_";"/") | @base64d | fromjson | .iss' <<< "$JWT"
```

The output has to be identical to the issuer's registered `issuer_url`.